An open-source maintainer, Kwame, changed the argument order of a command two releases ago. A user now reports that an old invocation misbehaves, and nobody can tell from the file which release changed what.

The marketplace guide in plugin-dev's command-development skill recommends keeping version compatibility information in an HTML comment inside the Claude Code slash command. The comment records the command's version, the plugin version it requires, where breaking changes are documented, and a version history in which breaking changes are marked BREAKING. The guide's template looks like this:

```markdown
<!--
COMMAND VERSION: 2.1.0

COMPATIBILITY:
- Requires plugin version: >= 2.0.0
- Breaking changes from v1.x documented in MIGRATION.md

VERSION HISTORY:
- v2.1.0: Added --new-feature flag
- v2.0.0: BREAKING: Changed argument order
- v1.0.0: Initial release
-->
```

In Kwame's case, one line of that history would identify the release and MIGRATION.md would hold the details.